**Flat records and FHIR resources compared: time and provenance in clinical-note-extract**

Anthropic's anthropics/healthcare repository contains the clinical-note-extract skill, which turns clinical notes into structured records. Flat records are its standard output, and FHIR resources are offered when a user names FHIR as the target. The two formats hold timing and provenance in different places.

**Timing.** A flat record states when a finding applies through one axis, `temporality`, which takes the values current, historical or hypothetical. FHIR output covers two of the three through `Condition.clinicalStatus`: a `current` finding is exported as `active` and a `historical` finding as `inactive`. The third value has no counterpart. The skill notes that no native FHIR field exists for `temporality: hypothetical`, so the export drops it or expresses it as a `RiskAssessment` resource.

**Provenance.** In a flat record, the evidence for a value sits in dedicated fields: `span`, the verbatim text from the note, and `location`. The FHIR export carries this pair into `Condition.note` or into a provenance extension.

| Information | Flat record | FHIR export |
|---|---|---|
| Current finding | `temporality: current` | `Condition.clinicalStatus` is `active` |
| Past finding | `temporality: historical` | `Condition.clinicalStatus` is `inactive` |
| Hypothetical finding | `temporality: hypothetical` | omitted, or `RiskAssessment` |
| Evidence in the note | `span` + `location` | `Condition.note` or a provenance extension |

Hypothetical findings are the case where the formats differ most. A flat record holds that label on the same axis as the other two values, while FHIR output requires a choice between omission and a separate resource type.